The Zoom plugin's Android Lifecycle Workflow ends its operational sequence with cleanup. The sixth and last step for an Android app on the Zoom Video SDK reads: "On leave/disconnect, unsubscribe listeners and release resources." The instruction covers both cases, leaving the session and being disconnected from it. This workflow page belongs to the Video SDK skill of the Zoom plugin for Claude, which is in the partner-built folder of Anthropic's knowledge-work-plugins GitHub repository.